**How to approach a Claude Cowork setup for sales, following Anthropic's webinar**

Anthropic's on-demand webinar "How Anthropic's sales team run their week with Cowork" covers setup, workflows and control. Its topics can be arranged into four steps for a sales team.

1. **Wire up three things.** The webinar names connectors, context and skills as the parts of a sales setup in Claude Cowork.

2. **Check what Claude needs to know.** The purpose of that wiring is for Claude to know the team's pipeline, its accounts and the report formats that its leadership expects.

3. **Put the setup to work on a recurring report.** The webinar's Friday forecast is an example. It draws on Salesforce and BigQuery, and it arrives in the format that leadership already expects, which matches the report-format knowledge in step 2.

4. **Keep people and existing systems in charge.** Under the heading "How to stay in control," Anthropic lists plain-language prompts and human approval on every send. Salesforce and the team's data warehouse remain the system of record, meaning the authoritative home of the data.

For the Friday forecast, steps 3 and 4 fit together: Claude Cowork pulls the forecast from Salesforce and BigQuery, the seller directs the work with prompts in plain language, and a person approves anything that is sent.